**Q: How do I push Claude Desktop settings to managed devices, and what about machines with no outside network access?**

For Claude Desktop on AWS, Google Cloud, or Microsoft Foundry, you export policy templates from the setup UI and then push them through Intune, GPO (Group Policy Objects), or Jamf. Anthropic's June 22, 2026, announcement presents this as deploying the app like any other that you already manage. For air-gapped environments, which are networks cut off from outside connections, Anthropic provides an offline installer.